**Which tools does SEO by Markifact use to look up search terms and see what rival sites are doing?**

Its listing in the Claude marketplace names three: Semrush, Ahrefs or DataForSEO. The SEO by Markifact plugin works through a component called Markifact's SEO MCP, and the listing says that this MCP researches keywords, backlinks and competitors with one of those services. That research is listed alongside the MCP's other jobs, which are pulling Google Search Console and Bing Webmaster reports, inspecting indexing, and submitting sitemaps and URLs.